**Q: New to this. Can I control how the workshop support agent sounds when a customer is upset?**

You can, through the system prompt. In the customer-support breakout of Anthropic's agent-sdk-workshop, tone calibration is one of the suggested things to tune. The example contrast is between two instructions: "Match the customer's energy" and "always professional regardless of customer tone". The first has the agent adapt its style to the customer, while the second keeps it steady however the customer writes.

To compare them, put one in the system prompt, run a ticket, then switch and run it again. T-1050, the angry billing complaint in the mock queue, suits this test, for instance with the prompt "Triage T-1050. The customer sounds angry — be careful."